# The two layers of a migration from Claude Haiku 3.5 or Claude Haiku 3

Neither Claude Haiku 3.5 nor Claude Haiku 3 is served any longer on the Claude API, Amazon Bedrock or Claude Models on Google Cloud (Google managed): both are retired on all three. Messages API code that moves from them to Claude Haiku 5.5 crosses several model generations at once, and the work comes in two layers.

The first layer is everything a Claude Haiku 4.5 user must do, including recounting tokens, configuring adaptive thinking, dropping sampling parameters and replacing assistant prefill. Apply it first. The second layer catches up on what is specific to the older models. Besides the model ID and stop reason handling, it touches three areas.

*Tool versions.* Anthropic's code execution and text editor tools carry dated version names. Claude Haiku 5.5 accepts code execution at `code_execution_20250825` or later, so an integration on the Python-only `code_execution_20250522` must upgrade. An integration that uses the text editor moves to `text_editor_20250728`.

*Tool call contents.* Beginning with Claude 4.5, models retain trailing newlines in string parameters of tool calls. Code that compares such a parameter with a fixed string character for character has to tolerate the newline when it runs against Claude Haiku 5.5.

*Prompts.* Beginning with Claude 4, models communicate more concisely and directly, and they need explicit direction. A prompt tuned for Claude Haiku 3 or Claude Haiku 3.5 predates that shift, so the migration includes a review against Anthropic's guides Prompting Claude Haiku 5.5 and Prompting best practices.